**Four organization controls with their own settings**

Choosing which connectors members can add, setting plugin policy for the Claude Code command line, exporting Cowork activity, and submitting a plugin for a public listing are each handled in their own place in a Claude Team or Enterprise organization. They correspond to **Organization settings > Connectors**, Claude Code managed settings, monitoring, and the directory's developer portal. All four are separate from plugin availability, the per-plugin setting for which plugins members can use in claude.ai and Cowork.